Some teams need both structured and flexible access to data. For those teams, a Claude marketplace listing for an S&P Global data plugin points to a combination of two offerings. One is S&P Global - Adaptive Retrieval. The other is the listed plugin, which serves systems that know exactly what they need and can be used alongside it: S&P - Deterministic Retrieval.